**Briefing: The Spark Plugin for Teams That Share Email**

**Subject.** Spark is a Claude marketplace plugin that connects Claude to email in Spark. This briefing covers the features that matter most when colleagues work on messages together.

**Routing messages.** Triage means sorting and routing conversations, and the plugin gives Claude a broad set of such actions. Some tidy a mailbox: archive, pin, snooze, move, label and mark as done. Others involve colleagues: Claude can share a message with the team, and it can assign or delegate messages. All triage depends on write access, so it works only where the user has enabled that permission.

**Discussing a thread.** On shared threads, Claude can post team chat comments. The listing calls this feature "Collaborate in context."

**Tool inventory.** Nineteen tools are listed. In alphabetical order they are `accounts`, `action`, `attachment`, `availability`, `comment`, `contact-action`, `contacts`, `draft`, `emails`, `event`, `events`, `folders`, `meeting`, `meetings`, `search`, `team`, `template`, `templates` and `thread`.

**How tools reach Claude.** According to the listing, discovery is dynamic and happens when Spark Desktop is running. The stated result is that "Claude always sees what’s actually available."

**Points to check before use.** A team member who wants Claude to assign or share messages should confirm two things: that Spark Desktop is running, and that write access has been enabled for the account or shared inbox in question.